A backend engineer at a logistics firm wants a single function that can sort every incoming Zoom message before handing it to more specific code. He wonders whether each kind of message needs its own parser.

According to the WebSockets event reference in the partner-built Zoom plugin (in Anthropic's knowledge-work-plugins repository), all Zoom WebSocket events follow one JSON structure:

```json
{
  "event": "event.type",
  "event_ts": 1706123456789,
  "payload": {
    "account_id": "abcD3ojkdbjfg",
    "object": {
      // Event-specific data
    }
  }
}
```

`event` is a string that identifies the event type, so his function can branch on it. `event_ts` is a number, a Unix timestamp in milliseconds. Inside `payload`, `account_id` is a string holding the Zoom account ID, and `object` is the event-specific payload. One parser therefore covers the outer layer, and only `payload.object` needs handling per event type.